**Does `completed` always mean someone picked Completed?**

*My report counts `status: "completed"` as "control completed." The total seems higher than I expected.*

Not every `completed` comes from the Completed value. In the Compliance API's `org_security_control_attestation_updated` activities, `status` has three documented values: `completed` for Completed, `accepted_risk` for Accepted risk, and `control_failed` for attested as Failed. An information-only control on the Security posture page can be given the value Reviewed, and the Activity Feed records that as `completed` too.

The activity gives you no way to separate the two cases by control kind, because the feed does not say whether a control is automatic, manual, or information-only. A label such as "Completed or Reviewed" describes that count more accurately.